**Blocking one site inside an allowed wildcard**

A build engineer lets Claude Code's confined commands reach every subdomain of his company's domain with one wildcard entry. One subdomain hosts a fragile legacy server that falls over under scripted traffic. To exclude it, he was about to drop the wildcard and list thirty hosts individually.

The setting that fits is `sandbox.network.deniedDomains`, added in Claude Code 2.1.113 on April 17, 2026. It belongs to the network settings of the sandbox, the restricted environment for commands, and it blocks specific domains even when a broader `allowedDomains` wildcard would otherwise permit them.

He keeps a wildcard such as `*.example.com` in `allowedDomains` and adds `legacy.example.com` to `sandbox.network.deniedDomains`. The denial wins for that host while the other subdomains stay permitted. The setting needs 2.1.113 or newer, which `claude --version` confirms.